A connection to megascenes.com and a set of instructions for producing animated text cards as an MP4 are the two things bundled in one Claude marketplace plugin. The connection comes from the component called "Video Generator Megascenesapp", while the instructions belong to the component called "motion-title-cards". Both are included in Video Generator, the plugin made by MegaScenes.